A tracker other than Jira, Linear or Asana can still feed Launch Radar from anthropics/claude-for-legal: the team swaps in that tracker's MCP and revises the `tracker-reader` system prompt to match. Teams on just one of the three supported trackers remove the two they don't use. In either case, the tracker's MCP URL goes into both `agent.yaml` and `subagents/tracker-reader.yaml`, under the entry named `mcp_servers`.